`role_assignment_granted` and `role_assignment_revoked` are the Compliance API activity types that record changes people make to a folder's sharing, and they are logged on the folder. Moves have their own types, `claude_artifact_moved` and `claude_artifact_folder_moved`. All four appear in the feed at GET `/v1/compliance/activities`, and they matter because a folder can give people access to an artifact beyond the artifact's own sharing audience.